Priya, a freelance web developer, signed in to Claude Code in her terminal with her claude.ai account and noticed plugins she had never installed locally, each with a name ending in `@synced`. She wondered where they came from.

They are the plugins enabled for her claude.ai account. In terminal sessions where you sign in with that account, Claude Code downloads those plugins into `~/.claude/plugins/synced/` and loads each one as `<name>@synced`.

The setting behind this is `syncClaudeAiPlugins`, a Boolean that requires Claude Code v2.1.273 or later. It is unset by default, which means sessions signed in with a claude.ai account sync the account's plugins. Writing `true` has the same effect as leaving it unset, so Priya has nothing to configure if she wants the plugins. Only `false` turns the download off.